**`state` as the deciding field when timestamps are equal**

`state` settles the verdict in the Compliance API's daily Security posture check when the newest stored activity is `attested`, `changed`, or `renewed` and its `created_at` equals `attested_at`. Treat `null` as `in_force`.

- `in_force`, `status` pairs with the activity's value: Match.
- `in_force`, `status` does not pair: Look into; contact Anthropic support once.
- `review_due`, `check_passing`, or `setting_changed`: Expected. The attestation is not in effect; act once on each new state without waiting for an activity. Returning to `in_force` resets this.